The length of a request sent by a Claude Code HTTP hook came from the request's own body as of version 2.1.326 (November 16, 2026). Someone who had written a length or a transfer encoding into the hook's configuration saw those values have no effect, because the release made HTTP hooks disregard the `Content-Length` and `Transfer-Encoding` entries in their `headers` setting.